**Q: New to C++ on Windows here. Which string types should I use so Unicode text works properly in Zoom Meeting SDK chat?**

Use wide strings. The Windows chat example in the partner-built Zoom plugin, which lives in Anthropic's knowledge-work-plugins repository, advises `wchar_t*` and `std::wstring` for proper Unicode support, and it counts this among its common pitfalls. The example's own helper functions follow that advice. Its `sendMessageToAll` function, which posts a chat message to every participant, accepts a `const wchar_t*`, and callers pass literals with the `L` prefix:

```cpp
sendMessageToAll(L"Hello everyone! Bot has joined the meeting.");
```

For incoming messages, the example prints the sender's name and the message content with `std::wcout`.